Two columns on a whiteboard are meant to settle an argument at an astronomy-club newsletter service: stay on the legacy Claude Opus 5.5, or move to Claude Opus 5.6? The developer starts filling them in and finds most rows repeat.

In the lineup comparison, both models have a 1M-token context window, 128K max output, and a base price of $4 input and $20 output per million tokens (MTok). Both run adaptive thinking, where the model decides how much to think, always on, with a default effort of `medium` on the Claude API.

One row differs. The reliable knowledge cutoff, the date through which a model's knowledge is most extensive and reliable, is June 2026 for Claude Opus 5.5 and October 2026 for Claude Opus 5.6. For changes beyond those headline specifications, the developer should read the Claude Opus 5.6 migration guide.